**Which products appear in Claude's organization analytics for artifacts?**

*I'm new to Claude's organization analytics API. If I split the `/artifacts` data by product, which labels should I plan for?*

Plan for four: `chat`, `claude_code`, `cowork` and `chat_cowork_unified`. Those are the surfaces that create artifacts, so they are the only `product` values that occur on `/artifacts`. The label `chat_cowork_unified` refers to Chat and Cowork unified, which is Cowork's features inside claude.ai chat.

You won't see `office_agent` there. It is one of the canonical Cost & Usage product names, and it can appear on the beta Get Connector Usage endpoint for Claude Enterprise (`GET /v1/organizations/analytics/connectors`) when you group by `product`, but it isn't among the `/artifacts` values.